**Five days ago a cleanup script removed one of the custom roles for our EFS bucket in Google Cloud. I applied the setup again and it's still broken. Why?**

An apply can't bring back a deleted custom role. For a Cloud Storage bucket used as customer-owned storage in Enterprise Frontier Safeguards (EFS, in beta), that case has its own command:

```bash
gcloud iam roles undelete
```

It has to run within 7 days, so you have about two left. Applying the setup file again is the fix for a different problem, changed grants or settings. When you do that, use the same values as before and read the plan to check that it destroys nothing. Also tell your Anthropic account team now: data from failed writes can be lost after about 46 hours and is deleted by about 72.